`allowed_domains.0: IP addresses are not supported...` is an example of the message in the 400 `invalid_request_error` that Claude Managed Agents returns for an invalid web tool domain list. The part before the colon locates the problem: `allowed_domains` is the name of the list, and `0` is the index of the offending entry. Indexes are zero-based, so `0` means the first entry. The text after the colon states the violation, here an IP address used in place of a hostname.